**I'm diagramming the data flow for an EFS workspace with our own key attached. Where does Sealed Safety Data end up, and does encryption come before or after the write?**

It ends up in your bucket, and encryption comes first. Enterprise Frontier Safeguards (EFS) on Claude Platform is a form of zero data retention in which the workspace's Sealed Safety Data is written to storage that you own. When a customer-managed encryption key (CMEK) is attached to that workspace, the order is:

1. Anthropic encrypts the Sealed Safety Data under your key.
2. Anthropic writes the encrypted data to your bucket.

Mark EFS as beta on the diagram, since that is its current status.